**I assumed that if I have Outlook connected, the Lumnia plugin will just email the law firms from my account on its own. Is that how it works?**

No. The Lumnia plugin for Claude, which helps users draft legal requests and shortlist law firms, offers two ways to send invitations to firms. One is through Lumnia itself. The other is through your connected mail tool, such as Outlook, and that route is used with your approval. Outlook is given as an example of a mail tool. Whichever way the invitations go out, you confirm the engagement in Lumnia.